**Getting an eligibility list file with an Anthropic API key**

With an API key in `$ANTHROPIC_API_KEY` and a version ID in `$ELIGIBILITY_LIST_ID`, an approved platform can pull an eligibility list file directly from the Claude API at `https://api.anthropic.com`:

```bash
curl https://api.anthropic.com/v1/user_profiles/eligibility_lists/$ELIGIBILITY_LIST_ID/content \
    -H 'anthropic-version: 2026-10-21' \
    -H 'anthropic-beta: platform-efs-attestation-2026-11-05' \
    -H "Authorization: Bearer $ANTHROPIC_API_KEY"
```

The key travels in the `Authorization: Bearer` header. This command calls the beta endpoint Download Eligibility List, which platforms without Anthropic's approval cannot use.